Two other unrevoked certificate authorities (CAs) under **Certificates** on the correct MCP tunnel's page mean that an unused certificate on that tunnel has to be revoked first. This check applies in Claude Enterprise when an install is being pointed at the correct tunnel and its CA was created by the setup component. The limit behind it is the tunnel maximums, under which the CA must fit. Such an install also requires a setup token for the correct tunnel, which an Owner provides.